**The Claude Code VS Code extension comes back after an uninstall**

If the Claude Code extension reappears in VS Code after you removed it, the Claude Code CLI put it back. That happens when VS Code is running and you run `/ide` from an external terminal. Versions before v2.1.318 had a second trigger: launching `claude` in the integrated terminal. To keep the extension off, change one setting and then repeat the uninstall. The setting is in `~/.claude.json`, where the key `autoInstallIdeExtension` must be `false`.